**Q: Can I use Claude's web fetch tool from Managed Agents, or is it only a Messages API thing? We run on Google Cloud.**

Both APIs offer it. Web fetch, the tool that lets Claude retrieve full content from webpages and PDF documents, is available for all models through the Messages API and through Managed Agents on three platforms: the Claude API, Claude Platform on AWS, and Claude Models on Google Cloud (Anthropic managed). Setup differs between the two APIs. With the Messages API, you add a `web_fetch` tool to the request's `tools`. With Managed Agents, web fetch belongs to the agent toolset and is on by default once you add that toolset, although `max_uses`, `citations` and `cache_control` are not available there.